Getting at insights, analyzing customer experiences and finishing marketing tasks across Adobe CX Enterprise can be done through natural-language requests, according to a plugin listing in the Claude marketplace. The two groups of users that the listing names for this are marketers and business practitioners, and the plugin that offers it is Adobe CX Enterprise Coworker.